Field technicians for a solar installer call their help desk by video from rooftops and basements, where the signal drops often. The app's maintainer wants dropped calls to be recoverable, and he also wonders what cleanup his code owes once a call is over.

His questions match the last two steps of the native mobile SDK scenario for Zoom Contact Center, in the partner-built Zoom plugin from Anthropic's knowledge-work-plugins repository. The scenario's goal is a mobile app that launches chat or video and recovers from interruptions. After the app has initialized the SDK context, built a `ZoomCCItem` for the channel and launched the service UI, it has two remaining jobs:

- Handle disconnect/rejoin links for video.
- End the flow and release service resources.

The rejoin handling serves the recovery goal for video, and the release step closes out the service once the session is finished.